# How to start an agent cautiously and speed it up after review

The Claude Agent SDK controls tool use globally through a permission mode, one of `default`, `dontAsk`, `acceptEdits`, `bypassPermissions`, `plan` or `auto`. You can fix the mode when a query starts or swap it during a streaming session. These steps use the Python SDK.

**1. For a run that keeps one mode, pass it to `query()`.**

```python
from claude_agent_sdk import query, ClaudeAgentOptions

async for message in query(
    prompt="Help me refactor this code",
    options=ClaudeAgentOptions(permission_mode="default"),
):
    if hasattr(message, "result"):
        print(message.result)
```

**2. For a run whose mode will change, use `ClaudeSDKClient`** and call `set_permission_mode()` when you are ready, for instance once you have looked over Claude's initial approach.

```python
import asyncio
from claude_agent_sdk import ClaudeSDKClient, ClaudeAgentOptions


async def main():
    async with ClaudeSDKClient(
        options=ClaudeAgentOptions(permission_mode="default")
    ) as client:
        await client.query("Help me refactor this code")
        await client.set_permission_mode("acceptEdits")
        async for message in client.receive_response():
            if hasattr(message, "result"):
                print(message.result)


asyncio.run(main())
```

**3. Know what the switch grants.** It applies at once. From that moment `acceptEdits` approves file edits and filesystem commands like `mkdir`, `rm` and `mv` without asking, as long as the paths lie inside your working directories. Paths outside that scope, writes to protected paths and recognized critical-path removals are not auto-approved, and Bash commands that aren't filesystem operations still need normal permissions.

TypeScript offers the same two entry points: `options: { permissionMode: "default" }` in the `query()` call from `@anthropic-ai/claude-agent-sdk`, and `await q.setPermissionMode("acceptEdits")` on the object that `query()` returns.